A tutoring platform shows teachers a table of past agent conversations with Previous and Next buttons. To make Previous work, the developer has been keeping a stack of every page already visited.

The session list in Claude Managed Agents (beta) supports both directions itself. Results from `GET /v1/sessions` are paginated, and the `limit` query parameter sets the page size. A response carries cursors, which are markers for a position in the list:

- To go forward, pass `next_page` as the `page` parameter of the next request.
- To go back, pass `prev_page` as the `page` parameter.

The cursors also mark the ends of the list. `next_page` is `null` when there are no more results, so Next can be disabled. `prev_page` is `null` on the first page, so Previous can be disabled. Both buttons need only the cursors from the page currently on screen.